# Questions about membership and disputes in MCP groups

The answers reflect SEP-2149, the Model Context Protocol (MCP) process proposal on group governance. It was created on 2025-01-15 and reached Final status, so it preserves the accepted design and omits later changes.

**I am a Member on the MCP Contributor Ladder. Am I a WG Member too?**
The two are distinct. Member is an org-wide role, and WG Member is a participation level within one specific group. A person can hold either without the other.

**What does WG Member status take?**
Four things, in Working Groups and in Interest Groups that adopt the tier: sustained participation over 3 months, meaningful contributions in code, spec text, reviews or documentation, a nomination, and no objections within 7 days.

**Who nominates, and whose objection counts?**
An existing WG Member or a Lead nominates. Leads, Core Maintainers and Lead Maintainers are the people whose objection matters.

**Can the group vote on a membership dispute?**
Membership and participation disputes are not for group-level resolution, and they go straight to Core Maintainers. So do scope disputes, authority disputes, conflicts across groups, and code of conduct or behavioral concerns.

**What stays inside the group?**
Technical and design disagreements within its scope should be resolved locally first. Working Groups use lazy consensus, a vote and then escalation, and an Interest Group's Facilitator looks for rough consensus before escalating.

**Who handles an escalation?**
The Core Maintainer group designates one Core Maintainer, who should not share organizational affiliation with the parties involved, to resolve the issue and report back to the group.

**What can that person do?**
Three responses are available: give binding guidance, request more information, or recommend deliberation by the full Core Maintainer group.